**Four reasons a Zoom meeting lookup can fail**

Thirty days after its last use, a Zoom meeting expires, and a REST API request for it then fails. Three other situations give the same result: a deleted meeting, an invalid meetingId, and a UUID with the wrong encoding. According to the common-errors reference of the Zoom plugin in Anthropic's knowledge-work-plugins repository, all four surface as HTTP 404 with Zoom error code 300 and the message "Meeting not found."